Smartbear, written with a lowercase "b", is the connector that comes with the SmartBear plugin for Claude. It is the only item shown under "What’s included" on the plugin's page in the Claude marketplace. The page labels it "Connector" and marks it "Runs on your computer", meaning that it runs on the user's own machine.